**Two questions to ask about a private authorization server**

When Anthropic is blocked by an OAuth authorization server's source-IP allowlist, or the server lives inside your network, answer two questions before an Owner adds the connector for a Claude Enterprise MCP tunnel. First, does the authorization server have a route on the tunnel? If not, skip the standard steps and set up OAuth sign-in. Second, given a route, is there split metadata? If there is none, the standard steps are again replaced, this time by setting the **Tunnel OAuth configuration**.